A developer building a database-migration agent on the Claude API watches it resend its growing conversation on every turn. Her back-of-envelope estimate says that paying less for the resent part would shrink the bill by a factor of fifty, and she wants something to check that against.

The feature is prompt caching, which reprices already cached input at the model's cache-read rate. Anthropic's published results for agent loops show a several-fold cost reduction at high cache hit rates, and the current figures are on the Cost Optimization page. That range serves as a sanity bound on an estimate for a specific workload. Fifty-fold is far outside it, so she should recheck her inputs: whether she counted unique per-request payload as cacheable, and whether she used the cache-read rate for her model, which differs between models. The published range is directional and guarantees nothing for her agent.